Three weeks before the quarter ends, a regional sales vice president doubts the number that his managers have given him. He wants to know which open deals are shaky and which might close later than promised.

For these questions the Endgame plugin for Claude includes `pipeline-review`. Its Claude marketplace listing says that the skill reviews active GTM (go-to-market) pipeline for reps, managers, teams, segments, regions, accounts or time periods. That range of scopes lets him ask about his whole region, one manager's team or only the current quarter.

The skill is meant for requests about pipeline review, forecast inspection, deal risk or slip risk. After adding the Endgame plugin to Claude, he might write, "Do a forecast inspection for my region this quarter," and follow it with a question about slip risk for a single rep.